Grace manages IT for a consultancy. Last week she connected the firm's project tracker by clicking through its sign-in and consent screen, so no password or key was ever typed into Claude's settings. Now she is listing what arrives at the proxy machine and isn't sure the tracker belongs on the list.

It does. A bundle, in **Organization settings > Claude Tag**, is where an organization saves credentials, and Anthropic stores them. For a service that the organization signed in to with OAuth as a bundle credential, the self-hosted Agent Proxy gets that service's access token. The proxy runs in the firm's network and can add credentials from the organization's settings to a session's requests.

Grace records the tracker's access token among the values that the proxy receives, next to static secrets such as bearer tokens and passwords.